**Everyday file formats that Claude understands**

Claude, Anthropic's AI collaborator, works with files as well as typed questions. Anthropic's Claude product overview page lists the file types that Claude can understand. Four groups on that list cover most office work: documents and text, spreadsheets, presentations and images.

The documents and text group is the longest of the four. It includes Word documents (.docx and .doc), PDF files (.pdf), plain text (.txt), Markdown (.md) and HTML (.html). Three structured text formats are in the same group: JSON (.json), CSV (.csv) and TSV (.tsv). A CSV or TSV export is therefore listed under documents and text, not under spreadsheets.

The spreadsheet group consists of Excel files with three extensions: .xlsx, .xls and .xlsm. The presentation group consists of PowerPoint files with two, .pptx and .ppt.

For images, Anthropic names common formats such as .png, .jpg, .jpeg, .gif, .svg and .webp. The wording is "common formats like" these six, so they are offered as examples.

The list is not the limit of what a user can bring to Claude. Connectors are the links between Claude and outside tools, databases and applications, and Anthropic states that users can also use them to view additional files. Someone preparing a quarterly review could find a .docx memo, an .xlsx budget, a .pptx deck and a .png chart all on the list, and could look to Connectors for further files.